Why would an update need a secret that isn't changing? For some changes to a credential that Claude uses from Slack, the secret has to travel with the request anyway. If a credential covers `billing.example.com` and you want it to cover a second host, send the secret along with the full new host list, which replaces the stored one. This rule applies to updates of Claude Tag Bundle credentials in the Claude Tag API, which is in beta and open only to Claude Enterprise organizations.